**Timeline: PR Review Toolkit agents across the life of a pull request**

Anthropic's PR Review Toolkit is a plugin (`pr-review-toolkit`) containing six specialized review agents. Its README recommends particular agents at four points in the life of a pull request (PR). Several recommendations are conditional on what changed.

**Stage 1: before committing.** The code-reviewer agent, which reviews code against project guidelines, checks general quality. If the change touched error handling, the README adds silent-failure-hunter, the agent that looks for silent failures in catch blocks, inadequate error handling and missing error logging.

**Stage 2: before creating the PR.** Up to four agents apply here. The pr-test-analyzer agent checks test coverage. The comment-analyzer agent is recommended if comments were added or modified, and type-design-analyzer if types were added or modified. The code-reviewer agent returns for a final sweep, so it appears in both of the first two stages.

**Stage 3: during PR review.** No single agent is fixed for this stage. The README suggests using any agent that matches a specific concern raised in review, followed by a targeted re-review after the fixes are made.

**Stage 4: after passing review.** Once the code has passed review, the README recommends code-simplifier to improve clarity and maintainability. This agent preserves functionality while improving the structure of the code.